Agents that search raw documents begin each question from scratch, and the facts that sit between documents appear in no single passage. That is the problem the README of a Claude Managed Agents tutorial gives as the reason for building a wiki first. Its answer is a store for agentic retrieval that holds on to sources and disagreements: provenance is attached to each fact, conflicting documents remain recorded as conflicting, and superseded figures remain superseded. The tutorial is the knowledge-wiki quickstart in the anthropics/claude-quickstarts repository.